A medical librarian is about to let trainees explore a clinical vocabulary through Claude. She asks whether a clumsy request could rename or delete an entry that other people rely on. With the SNOMED CT Terminology connector it cannot, because every tool in the connector is read-only and the connector never modifies terminology data. The connector gives Claude access to SNOMED CT, a clinical terminology, through SNOMED International's terminology server. What it offers are reading tasks: looking up concepts by code or name, validating that a code exists and is active, testing subsumption, navigating the hierarchy and expanding value sets. Her trainees can try all of them and the terminology stays as it was.